The instruction "only include important items" hasn't given a ferry-ticketing company's developer a clear standard for his tech digest, and he can't say what he'd put in its place.

The prompt in the Field monitor quickstart for Claude Managed Agents, a weekly blog-scanning agent on `claude-opus-5-6`, defines signal with a pair of contrasting examples. It ends with these lines in `agent.md`:

```markdown
Be ruthless about signal. A paper that restates a known result with a new benchmark is noise. A blog post that says "we shipped this in prod and here's what broke" is signal.
```

One example marks what to drop: a known result repeated on a new benchmark. The other marks what to keep: a firsthand report of shipping to production and what failed. He can adopt the quickstart or replace his vague adjective with these lines.